**Branch prefix in Claude Desktop**

**Branch prefix** is a Claude Desktop setting found in **Settings > Code** or **Settings > Claude Code**. Desktop prepends the value you enter to every worktree branch name, meaning the branches of Code tab sessions that run in their own Git worktree, an isolated copy of the project. It is useful for keeping the branches that Claude creates organized.